`deployment.created` opens the webhook lifecycle of a scheduled deployment in Claude Managed Agents. `deployment.updated` follows property changes, for example an edited schedule. `deployment.paused` fires on a pause by request or an automatic one, and `deployment.unpaused` fires when the schedule resumes. `deployment.archived` has several causes: the deployment was archived directly, or its agent was archived or deleted. `deployment.deleted` reports permanent deletion.